Anthropic's article "How to evaluate new models" treats public benchmarks as a useful starting place for understanding what models can do. It also says that at today's capability levels, benchmark margins alone can't tell the whole story. It gives two reasons. Advanced models are starting to saturate many benchmarks, and the small gaps between scores are sometimes due to infrastructure noise rather than performance.